A flagged message read, one of the requests on the Safety Cases API within the Claude Compliance API, can be authorized with an access token. When the request sends an access token, it needs no API key. The read fails with a 401 error under three token conditions: the token is invalid, the token has expired, or the token has been revoked.